**Comparison: capital-call-follow-up and document-coverage-audit in the Juniper Square plugin for Claude**

Two of the six skills in the Juniper Square plugin for Claude look across a group of investors for something outstanding. One looks for unpaid money and the other for undelivered documents. The descriptions below follow the plugin's listing on the Claude marketplace.

| | capital-call-follow-up | document-coverage-audit |
|---|---|---|
| Scope | A Juniper Square capital call | Everyone in a Juniper Square fund, for a tax year or quarter |
| Main question | Who still owes money on the call? | Did each investor receive their document? |
| What is examined | Unpaid amounts and the call notice | K-1, 1042-S, NAV statement or account statement |
| Easily overlooked cases | Partial payers are included | The skill flags what a quick search misses |

A capital call is a fund's request that investors pay in money they have committed. The capital-call-follow-up skill finds every investor with money still owed on the call, and someone who paid only part of the amount counts among them. It also checks that the notice was published to those investors and whether they opened it.

The document-coverage-audit skill works investor by investor. K-1 and 1042-S are tax forms, and NAV stands for net asset value. The period under review is a tax year or a quarter.

Both skills ship alongside contact-import, data-room-builder, entity-org-chart and investor-tearsheet, and the plugin also includes the Junipersquare connector, which connects to mcp.junipersquare.com.